**Q: My understanding is that house style and playbook positions are kept per plugin in claude-for-legal, not in the shared company profile. Have I got that right?**

You have. Anthropic's claude-for-legal plugins split setup questions into two groups. The shared company profile, a file that the legal plugins read in common, holds practice setting, company name, industry, what the company sells, size, jurisdictions, regulators, risk appetite and escalation names. The commercial-legal cold-start-interview skill says those questions should not be re-asked when the profile exists.

Plugin-specific questions stay with each plugin. These include playbook positions, review framework, house style and supervision model. So the commercial-legal interview still asks about your playbook even when it skips the questions about your company's industry or jurisdictions.